**Self-check: true or false about Anthropic Python SDK releases**

These statements concern the `anthropic` package, the Python SDK for the Claude API. It generally follows SemVer (Semantic Versioning) conventions, with some exceptions for minor versions. Decide on each statement before reading the answer.

**1. "Anything I can import from `anthropic` is protected from breaking changes until the next major version."**
False. Some library internals are technically public but are not intended or documented for external use. A backward-incompatible change to those internals may be released in a minor version.

**2. "A minor release can break my code even if I avoid internals."**
True. A backward-incompatible change may ship as a minor version when it isn't expected to impact the vast majority of users in practice. Code that does something uncommon can be among the few cases affected.

**3. "Taking each minor release is how I reach a new Claude API version."**
False. An API version is used on every Claude API request, and in the Python SDK it follows the SDK's major version. You move to a new API version by upgrading to a new major version of the SDK.

**4. "API version `2026-10-21` first appears in SDK version 2.0.0."**
True. Version 2.0.0 is the first release of the Python SDK whose requests use `2026-10-21`.

**5. "A team on a release earlier than 2.0.0 that wants `2026-10-21` should plan a major upgrade."**
True. This combines the two previous answers: a new API version comes with a new SDK major version, and for `2026-10-21` the first such release is 2.0.0.